A graduate student in linguistics wanted to try one small call to Claude before starting a transcription-analysis project. He had his credential ready but had never written such a call, and he spent an evening guessing at what it should look like.

Guessing is unnecessary. Anthropic's Getting started documentation contains an example request for the Claude API, and that example can serve as the test request when checking connectivity. The student refers to the example and sends the request using his own API key, the credential created by logging in to a Claude Console account. The key has to be valid, because requests to the Claude API need one.

Sending the example is the middle step of the check. To finish, he verifies that the request was successful, which can include looking at the response status code, the response body and any error messages.